Swapping in a different browser driver follows a fixed pattern: construct the driver, include it in `tools`, iterate over the tool runner, and close the driver once the loop finishes. The pattern carries over because the script depends solely on the abstract browser toolset from the Anthropic SDK. That script is `run` (`run.py` in Python, `run.ts` in TypeScript) in the Browser Toolset Quickstart of the anthropics/claude-quickstarts repository.